`/law-student:customize`, a skill in the law-student plugin of Anthropic's claude-for-legal repository, tells Claude to start by reading the plugin's config file:

```
~/.claude/plugins/config/claude-for-legal/law-student/CLAUDE.md
```

If the file does not exist, or if it still holds `[PLACEHOLDER]` values, Claude is instructed to tell the user: "You haven't run setup yet. Run `/law-student:cold-start-interview` first — customize is for adjusting a profile you already have."